Searching the worker's constructor for a place to put a password, a developer at a food-truck commissary comes up empty. The kitchen-booking server, an internal Model Context Protocol (MCP) server, expects credentials on each connection.

When an MCP server is wrapped as custom tools for Claude Managed Agents (beta), your own code is the MCP client, so credentials for the server are configured on the MCP transport, the object that carries the connection. This Python call connects with no authentication:

```python
streamable_http_client(MCP_SERVER_URL)
```

To send credentials in Python, configure an `http_client` and hand it to the transport. Other languages use their own setting: `requestInit` in TypeScript, `HTTPClient` in Go, `AdditionalHeaders` in C#, `.customizeRequest()` in Java, `.custom_headers()` in Rust, and `headers` in both PHP and Ruby.